**Confirming that a customer is linked**

After a customer approves your Claude Platform OAuth app for Linked billing (beta), verify in the Claude Console that the connection between their organization and your user profile exists. There are two places to look. Open the app's **Overview** tab and find the customer, with the connection ID that you stored, under **Linked customers**. A member of your organization with the Admin role can also open your User profiles page, where the profile is marked **Linked**. Other roles don't see that mark.